# The life of a review session across scheduled runs

A scheduled agent that resumes its session must decide, after each run, whether the saved session is still worth resuming. The Claude Cookbook's `scheduled_review.py`, written with the Python Claude Agent SDK, makes each of these decisions visible in its output.

Resumption depends on two files. The script keeps `.last_review_session` in its service directory, and the SDK keeps the session transcript under `~/.claude/projects/` (or under `projects/` in `CLAUDE_CONFIG_DIR` when that variable is set). When both survive, the run resumes and prints a `RESUME-LINK` line. Healthy continuity reads as `same_session=True` with a steady `recalled_findings` count, the number of earlier finding ids that came back. A slow decline in that count prints no marker and has to be caught by a threshold in the operator's alerting.

An outright break is different. If the session or the echo was lost, or recall hit zero, the script prints `RESUME-LINK-BROKEN`. The exit code is still 0 and a new baseline has been saved, but the line warrants an alert.

Failures with exit code 1 divide by what they imply about the session. The subtype `error_max_structured_output_retries` points at the reply: it repeatedly failed schema validation, or a model fallback retracted it with no retry remaining. The session file stays. The subtype `error_during_execution` on a resumed run usually points at a session that no longer resumes, commonly a missing transcript, although a transient connection failure lands here too. The script prints `SESSION-FILE-CLEARED: next run reviews cold`, and the next cycle rebuilds the baseline.

A review can also complete and then fail to write its state, typically on a full or read-only disk. `SESSION-STATE-NOT-SAVED` marks that case, again with exit code 1. The findings stand and need no rerun once the disk is fixed. A following `SESSION-FILE-STALE` means the previous session will be resumed, and `SESSION-FILE-CLEARED` means a cold start.